Zoho Books appears in the Claude marketplace at claude.com/marketplace/plugins/zohobooks under the tagline "Accounting tasks made simple with Claude". Its listing describes connecting Zoho Books to Claude so that a user can get answers from their accounting data and handle everyday tasks by chatting about what they need. The user can ask about sales, expenses and receivables, or have Claude create and update records, without searching through lists or opening each record manually in Zoho Books.